A call-center analytics firm grades thousands of transcripts against one long scoring rubric. Its cost forecast assumed that reusing the rubric costs a tenth of the normal input price on any Claude model, and the forecast came out too high.

The reuse is prompt caching, and a cache read is a request served from an already stored prefix. On the Claude API the read price depends on the model:

| Model | Read price vs base input | Per million tokens |
|---|---|---|
| Claude Fable 5.2, Claude Mythos 5.2 | 0.025× | $0.20 |
| Claude Fable 5.1, Claude Mythos 5.1 | 0.025× | $0.25 |
| Claude Opus 5.6, Claude Opus 5.5 | 0.05× | $0.20 |
| Claude Sonnet 5.6, Claude Sonnet 5.5 | 0.05× | $0.10 |
| Other models | about 0.1× | depends on base price |

The firm should forecast with the row for the model it actually calls, because the one-tenth figure overstates read costs on the eight named models.